List Telemetry Destination Workspaces is a Claude API organization endpoint that returns the workspaces on a telemetry destination's workspace list. Results are ordered with the newest entry first. The request uses the `GET` method, and the destination whose list is wanted is named by the `{destination_id}` segment of the path:

```
GET /v1/organizations/telemetry_destinations/{destination_id}/workspaces
```

Unlike the add and remove endpoints for the same list, this path has no `{workspace_id}` segment.